`[claude-code:unrecognized_model]` is a diagnostic line that Claude Code can show for a model ID such as a gateway alias. To stop it for a given ID, add an entry to the `modelOverrides` setting that has that ID as its value and an Anthropic model ID as its key. In this settings file, `my-gateway-opus` is a placeholder for your own gateway alias:

```json
{
  "modelOverrides": {
    "claude-opus-4-7": "my-gateway-opus"
  }
}
```